About half a page is the threshold for continuous prose in materials built by Anthropic's lesson differentiation skill for K-12 teachers. When a section goes beyond that length, Claude is told to rework it first and only then create documents. Acceptable fixes are dividing the section in two, converting it to bullets, or recasting it as a table. The threshold belongs to the density rules of `k12-lesson-differentiation`, a skill in the k12-teacher-skills repository.